The insurance industry faces a talent crisis, and Anthropic's customer story on DXC Technology frames the speed that Claude brings to DXC's work as extra capacity for that industry. On what insurers ought to do about it, the story quotes the view that carriers "should be clamoring to increase capacity and competency of their workers." That position belongs to Bill Pieroni, a DXC executive.